If a user's own MCP server stops loading on a self-hosted runner or in a cloud session, its name may be the cause, and renaming it is the fix. Claude Code 2.1.285 reserved one server name in those environments, and close spellings, for instance `widgets_`, are blocked as well. The reserved name is `widgets`.